A setting key for a self-hosted Claude Managed Agents server uses dots to mark YAML nesting. `server.addr` means the `addr` key within the `server` section of the settings file:

```yaml
server:
  addr: 127.0.0.1:8400
```

The matching environment variable, where one exists, is built from the key. Start with `CMA_`, write the key in capitals, and replace every dot with two underscores. For `server.addr`, the result is `CMA_SERVER__ADDR`.